Two minutes after a rehearsal chat went quiet, a theater's stage-management developer logs in to the server to read the agent's cue notes. The folder has vanished, and he fears the notes went with it.

His app runs on Claude Managed Agents (beta) in a self-hosted sandbox, with the notes in a memory store. Removal is normal. When a session ends, or stays idle for the worker's idle limit (60 seconds by default), the worker performs a final sync and then removes the store directories that it created under `/mnt/memory/`. The lasting copy lives in the store, which he can view in the Claude Console.

One limit matters: the final sync can take up to 60 seconds, and any changes not uploaded within that time are lost.